**FAQ for teams that run `axt-verify`**

`axt-verify` is Anthropic's tool for verifying an organization's Access Transparency transparency log, a beta feature of the Compliance API. The log publishes checkpoints, which are signed statements that commit to all entries so far. These answers cover how the tool treats signing keys.

*Does `axt-verify` download keys from the API?*
No. Every release ships with its keys built in and never reads one from the API.

*How can I check a key that my tooling pins?*
Compare its fingerprint with the "Published key fingerprints" table in Anthropic's documentation. The table lists every key that signs checkpoints and sits outside the API, so the serving path cannot alter it. The same comparison works for a key saved from an earlier `GET /keys` response.

*An ML-DSA-65 signature is added on February 5, 2027. Is there work for us?*
There is none. `axt-verify` checks the signatures made by the keys that your release has built in.

*Is it the same when the ECDSA key is replaced?*
No, a replacement needs an upgrade. On one day, called the switch date, Anthropic begins signing with the new key, publishes the `axt-verify` release that contains it, and reissues each organization's latest checkpoint under it.

*Our log gets no new events for long stretches. Can we wait?*
The reissue includes logs that have not grown, so upgrade on the switch date anyway.

*What does a missed upgrade look like?*
A release without the key in use fails with exit status `1`. Running the matching release clears that failure.